**Our Claude federation rule says `"token_lifetime_seconds": 600`, yet a colleague insists the token dies after five minutes. Who has it right?**

Both of you, since you are describing different tokens. Workload Identity Federation (WIF) from GitHub Actions uses a pair. The first is the identity token that GitHub issues to the job, and it expires roughly 5 minutes after issuance. That is your colleague's figure.

The second is the Anthropic access token that actually calls the Claude API, and its lifetime is what the rule's setting refers to. The Anthropic SDK obtains it by exchanging GitHub's token on first use, caches it, and refreshes it automatically before it expires. Each refresh rereads the file named by `ANTHROPIC_IDENTITY_TOKEN_FILE`, so a job that outlasts the access token has to keep a current GitHub token available.